**Pinned background sessions in `claude agents`**

Pinned background sessions are those marked with `Ctrl+T` in `claude agents`. Claude Code 2.1.147 (May 21, 2026) gave them three behaviors. They stayed alive when idle, they were restarted in place to apply Claude Code updates, and under memory pressure they were shed only after non-pinned sessions. Pinning therefore delayed shedding but did not rule it out.